**Q: One of our federation rules shows `applies_to_all_workspaces` as true. Am I right that a workspace we create next month is covered too?**

Yes. In the `anthropic_federation_rules` data source of the Anthropic Terraform provider, a true value for the Boolean `applies_to_all_workspaces` means the rule is enabled for every workspace in the organization, including workspaces created after the rule.

The flag also changes how to read `workspace_ids`, the list of tagged workspace IDs on the same item. When `applies_to_all_workspaces` is true, `workspace_ids` is ignored at exchange time, the moment an issuer's token is exchanged for an access token. The list may still be non-empty, so a rule can show a few workspace IDs and still be enabled for the whole organization.